**Q: I lose so much time on big pull requests just working out which file to open first. Does cubic do anything about that?**

It does, through a feature called intelligent file organization. In cubic, the AI-powered code review platform, Claude groups and orders a pull request's files by dependency relationships instead of alphabetical order. Developers can then review the code in a logical sequence from top to bottom. Co-founder Paul Sanglé-Ferrière said in Anthropic's case study on cubic that "Developers don't even realize this is a problem until they experience cubic." He continued: "You realize you don't need to do mental gymnastics to figure out what's going on because the AI has organized everything for you."